**None of Anthropic's knowledge work plugins quite match my role. I heard one of them is for making other plugins and doesn't list any connectors. Did I hear that correctly?**

You did. It's called cowork-plugin-management, and it is one of the 11 plugins in the anthropics/knowledge-work-plugins repository. Its job is to create new plugins or customize existing ones for your organization's specific tools and workflows. Connectors are the links that wire Claude to external tools through MCP servers, and cowork-plugin-management is the only plugin of the eleven that lists none.